Multiple `compaction` blocks can build up in one long-running conversation on the Claude Messages API. Each holds a summary from threshold compaction, the beta feature (header `compact-2026-01-12`) that condenses older context whenever input tokens reach the configured trigger. The most recent of these blocks reflects the final state of the prompt. Its generated summary replaces the content that came before it.